**Q: Body on stdin plus flags in one `ant` command: what are the precedence rules?**

Anthropic's `ant` CLI merges the two, and the result depends on the field's type.

- **Top-level scalar:** the flag wins.
- **Top-level array:** the flag wins and replaces the stdin array entirely. Nothing is appended.
- **Object:** which side wins can depend on the `ant` version, so set it in the body or in flags, never both. `model` on `beta:agents create` is such a field.

Take this Managed Agents (beta) command:

```sh
ant beta:agents create --name "Staging Agent" \
  --tool '{type: custom, name: search_docs, description: Search the docs, input_schema: {type: object, properties: {query: {type: string}}}}' \
  < agent.yaml
```

`--name` overrides the file's `name`, and any `tools` listed in `agent.yaml` are dropped in favor of the single `--tool` entry.